A drafting agent at a concert promoter may read venue contracts but must never send them. The e-signature service enforces this by verifying agent tokens and rejecting one hard-coded `sub` string. The promoter is about to upgrade self-hosted Claude Managed Agents from 0.17.0.

After an upgrade from 0.17.0 or earlier, the `sub` claim has a different format. The hard-coded string no longer matches, so the deny rule silently stops applying and the drafting agent gets through.

Rewrite the rule to match on the `agent_id` claim. A service that trusts several issuers should match on `iss` as well. Where a rule has to use `sub`, make it match both the current value and the new format, which ends like this:

```
/issuers/<tenant>/agent/<agent-id>
```

`<tenant>` is normally `default`. Update the rule while the old release is still running.